**Which activity types should I filter on to track agent proxy credentials?**

*Q: I want the full history of our Claude Code agent proxy credentials from the Compliance API. What are the event names?*

The Compliance API activity feed, `GET /v1/compliance/activities`, has four lifecycle activity types for these credentials, which hold the secrets the agent proxy injects into requests from Claude Code sessions:

- `ccr_agent_proxy_credential_created`
- `ccr_agent_proxy_credential_deleted`
- `ccr_agent_proxy_credential_rotated`
- `ccr_agent_proxy_credential_updated`

Pass them in the `activity_types[]` query parameter, which cannot be combined with `exclude_activity_types[]`:

```
GET /v1/compliance/activities?activity_types[]=ccr_agent_proxy_credential_created&activity_types[]=ccr_agent_proxy_credential_deleted&activity_types[]=ccr_agent_proxy_credential_rotated&activity_types[]=ccr_agent_proxy_credential_updated
```

A page can hold fewer than `limit` activities while `has_more` is `true`, so keep paging until `has_more` is `false`.